Claude Platform's fast mode serves a supported Claude model, such as Claude Opus 5.5 or Claude Fable 5.2, through a faster inference configuration. Output tokens per second rise by as much as 2.5x over standard speed, and the price is a premium one. Nothing about the model's intelligence or capabilities changes, because the same model answers. The setting is opt-in: a Messages API caller requests it with `speed: "fast"`, except on Microsoft Foundry, where a separate `-fast` deployment sets the speed instead.